A hardware startup lets Claude look at its firmware code from Slack without editing it. An engineer's tracker watches only grants of write permission, so it stayed silent when view-only access to several repositories was added.

View-only changes have their own fields in the Activity Feed. When a Claude Tag Bundle's repositories change, the `ccr_agent_proxy_profile_updated` event includes `github_access_changes`, one item per GitHub organization. The Claude Tag API is in beta and open to Claude Enterprise organizations only.

In each item, `read_only_repo_ids_added` holds the GitHub IDs of repositories that became read-only, and `read_only_repo_ids_removed` holds those that stopped being read-only. These fields contain IDs, so the tracker must resolve names itself if it displays them. When `read_only_repo_ids_truncated` is `true`, a long list of read-only changes was cut, and the IDs shown aren't the full set.